An account representative comes back from two days at a trade show and has lost track of which follow-ups are waiting. He asks Claude, "What outreach is due today?" If the XO Medtech plugin is installed, that question fits its `daily-outreach-todo` skill. The skill works through today's outreach to-do list for an XO Medtech campaign, and it goes one contact at a time. According to the plugin's listing in the Claude marketplace, it is meant for moments when the user asks what outreach is due or wants to work their sequence or follow-ups. The representative names his campaign and deals with each contact in turn until the day's list is done.